Only one of the two roles in the anthropics/commerce-agents reference code ships with a delegate, that is, a second model call implemented as a `DelegateExtension`. The shopping side has none registered on `ShoppingAgent`. On the merchant side, `MerchantAgent` takes `extra_delegates`, and the instance already built in is `run_analysis`. For that built-in delegate, the commerce-architecture skill refers readers to the commerce-merchant-operations skill.